To show text from `claude-opus-5-6` as it arrives while letting another model take over after a refusal, a Python program combines streaming with the server-side fallback beta on the Claude API. Three arguments set this up: `stream=True`, `fallbacks="default"` and `betas=["server-side-fallback-2026-07-01"]`. They go to the SDK's `client.beta.messages.create` method, whose result is iterated event by event.

```python
client = anthropic.Anthropic()

stream = client.beta.messages.create(
    model="claude-opus-5-6",
    max_tokens=1024,
    fallbacks="default",
    messages=[{"role": "user", "content": "Why do buffer overflows happen in C?"}],
    betas=["server-side-fallback-2026-07-01"],
    stream=True,
)

for event in stream:
    if event.type == "content_block_delta" and event.delta.type == "text_delta":
        print(event.delta.text, end="", flush=True)
```